Client-side fallback is a middleware in the Anthropic SDKs: when a Claude request is refused, it retries that request on the fallback models that you list. Its counterpart, server-side fallback, moves the retry into the API, which tries a fallback model within the same call and returns one response. Both address classifier refusals, the declines that safety classifiers on some Claude models can issue.